One identity token written to disk at the start of a pipeline may not last through it. Under Anthropic's workload identity federation for the Admin API, each new process and each refresh needs a fresh JWT in the identity token file whenever the token is accepted only once. By default that applies to any JWT carrying a `jti` claim, GitHub Actions tokens among them. A pipeline that chains multiple `ant` commands should switch to a federation profile, which saves the access token between them.